**Harmless-looking calls suddenly started getting denied under `auto` this afternoon. Did the server decide they're all dangerous?**

Check the `reason_code` before concluding that. Under the `auto` permission policy in Claude Managed Agents (beta), the code sits in `evaluation.evaluated_permission` on the tool-use event, and a denial can carry either of two. `high_risk` means the server judged the call high-risk. `indeterminate` on a `deny` means it refused the call without reaching a determination, which happens, for example, when your organization has run out of credits or hit a spend limit. If that's the code you see, look at your credits and limits.

Read the code together with the outcome: `indeterminate` on an `ask` means the server made no determination and paused the call for your approval.